`bucket_name`, in the Terraform setup for a Claude Enterprise Frontier Safeguards (EFS) Amazon S3 bucket, names the bucket to create. It accepts 3 to 63 lower-case letters, digits and hyphens, with a letter or digit at each end:

```hcl
can(regex("^[a-z0-9][a-z0-9-]{1,61}[a-z0-9]$", var.bucket_name))
```

Use the name you entered in the Claude Console, or the name you gave the company that registers the bucket for you. Its companion `organization_id` takes the Anthropic organization ID, never the AWS Organizations ID. Copy it exactly, because Anthropic cannot use the roles if it differs.